Some findings in a legal review of a product launch need more depth than a review memo gives them; a novel AI feature or a children's product are the two examples Anthropic's claude-for-legal repository names. For any finding complex enough to warrant its own document, the product-legal plugin's `launch-review` skill directs Claude to start a separate, deeper assessment, and the skill it uses for that job is `feature-risk-assessment`.